support.claude.com is where to go when an IP allowlist (beta) lockout can't be fixed from inside the organization. If no admin or owner is able to reach the allowlist settings page, ask Anthropic support there to turn off the allowlist. This route serves both Claude Platform and Claude Enterprise organizations, and in Claude Enterprise the roles that matter are owner and primary owner, since admins can't change the list.